**Values of `error.details.unsupported` on a thread**

The `unsupported` field under `error.details` can accompany a `thread_unsupported_request` error on message threads (beta, Claude Messages API), but it isn't always there. Its values are:

- `context_management`: context management or compaction that threads don't support
- `cache_control`: more than 4 breakpoints
- `fallbacks`: the organization can't use `fallbacks` with threads
- `hipaa`: HIPAA readiness is enabled
- `inference_hooks`: Inference hooks are turned on

More values can be added. For an unfamiliar one, send the full conversation without `thread`.

```json
"details": {
  "error_code": "thread_unsupported_request",
  "unsupported": ["cache_control"]
}
```